**Q: I've been analyzing funds for years, and one-fund overviews that skip fees are useless to me. My understanding is that the summary skill in Claude's Morningstar plugin includes fees and holdings along with performance. Correct?**

Yes, that is correct. The `fund-summarizer` skill in the Morningstar plugin for Claude is used when summarizing a fund or ETF (exchange-traded fund), and its summary covers Morningstar ratings, returns, risk, holdings, fees and caveats. Fees and holdings therefore appear alongside returns and risk. It is one of five skills in the plugin, which enables financial analysis using Morningstar's proprietary data and research through the Morningstar MCP server.